`azure_base_url` (for Microsoft Foundry) and `gcp_base_url` (for Google Cloud Vertex AI) are manifest parameters that send the Claude Office add-in's requests to an organization's own gateway. The URL in either one must use HTTPS. The add-in calls the gateway from the browser, so two more conditions apply. The gateway has to meet the add-in's CORS (cross-origin resource sharing) requirements, which include returning `Access-Control-Allow-Origin: https://pivot.claude.ai` (or `*`) on every response, errors included. The organization's network also has to allow the gateway's domain.